**Q: I'm new to the rotation and got my first handoff from Claude. The "Start here" line at the top only had one thing in it. That's deliberate, right?**

Yes. The report template of the `oncall-handoff` skill in Anthropic's claude-tag-oncall plugin limits "Start here" to the single most important item for the incoming oncall, written as one line with its next step and the thread link. The rule is "One item, never a list", and everything else waits for the later sections.

Above that line sits a header giving the rotation, the window's start and end with timezone, and the names of the outgoing and incoming oncall. If the window isn't over yet, the header is marked "partial, as of HH:MM TZ". Otherwise that marker is left off.